Three habits matter when you repeat a bank link that Claude failed to save: complete it within 10 minutes, avoid closing Plaid, the bank-connection network, on your own, and go back to Claude immediately. Before repeating it, give the first attempt a minute or two and reopen the page, because only a bank that is still missing then went unsaved. This is the remedy for a linked bank that doesn't appear among your linked accounts in Personal Finance, Claude's US beta on Pro, Max and Ultra plans.